**I'm new to ngrok and not sure what my plan comes with. Can I find out through the ngrok plugin in Claude?**

Yes. According to the ngrok plugin's listing in the Claude marketplace, "It can also tell you what your plan includes and what you're using." Two questions are covered by that sentence: what the plan contains, and what the user is currently using. Someone who has added the plugin to Claude could ask, for example, "What does my plan include?" or "What am I using?" The listing presents this as an addition to the plugin's traffic tasks, such as putting a login in front of an app or routing two services on one domain.